When many people share one application, Claude API spans can record which of them sent each request. The Anthropic Python SDK carries that ID as OpenTelemetry baggage, attached before the call and detached in a `finally` block, with the W3C baggage propagator registered:

```python
from anthropic import Anthropic
from opentelemetry import baggage, context

client = Anthropic()

token = context.attach(baggage.set_baggage("user.id", "u_8813"))
try:
    message = client.messages.create(
        model="claude-opus-5-6",
        max_tokens=1024,
        messages=[{"role": "user", "content": "Summarize my order history"}],
    )
finally:
    context.detach(token)
```

An ID with an email address in it is discarded by the API for privacy, so an opaque value such as `u_8813` is the right kind. Organizations under a HIPAA or FERPA data-handling restriction with Anthropic get no value on their spans. The baggage key and the span attribute are both named `user.id`.